**I denied the call in Python and the tool ran anyway**

*In my Claude tool runner loop I sent my own denial with `runner.append_messages(message, tool_results)`, passing the yielded message and my results. I expected that to block the function, but it executed. Bug?*

That is how the Python runner behaves. What you did is a take-over: sending the assistant message and tool results yourself from the loop. In the beta tool runners for Python and C#, the tool function still runs afterward. Go has no take-over at all, since `AppendMessages` doesn't perform one.

In these three SDKs, gate approval inside the tool function and return a "user declined" result instead of executing. That means the function itself in Python, `Run` in C#, and the tool's handler in Go.